**The response `id` in a message thread**

In a message thread (beta, Claude Messages API), the response `id` is the handle for the stored conversation. After a create request, the API files the conversation, Claude's reply included, under that `id`. The next turn supplies it like this:

```json
"thread": {"type": "continue", "previous_message_id": "<previous response id>"}
```

That turn's response brings a new `id`, which is the one to use next. Threads are append-only, so always continue from the latest `id`; any given `id` can be continued only once.